An interactive page that Claude built in a chat or task can later be changed from a Code session in Claude Desktop on third-party (3P), provided the session runs on the user's own computer and the app is version 20.10192.0 or newer. New pages can be made there too. With **Manual** mode selected, the user gets a prompt before Claude creates one in the Code session, and before its first edit to one not yet saved in that session. These device-saved pages are called live artifacts.